Kofi manages a community website and has just paid for a person to approve a page before it is published. He has two questions: what happens to his money if nobody replies in time, and where he will see the reply.

With Countersignatory, the Claude marketplace plugin that sells bounded human judgments, an order ends in one of two ways. A responder, the human who handles the task, answers within the deadline, or the order is refunded in full automatically. Kofi does not have to request that refund. To follow the order, his agent calls the `countersignatory_get_order` tool, which returns the status of the order and the answer.